For LinkedIn Ads, TikTok Ads, Microsoft Ads, Amazon Ads and ChatGPT Ads, the Windsor.ai plugin for Claude can pause or enable and set budgets, according to its marketplace listing. LinkedIn Ads has extra coverage: the plugin also handles targeting, schedules and ads built from existing posts on that platform. Claude asks the user to confirm each of these changes before it runs.